**I opened the agent-decomposition folder in anthropics/cwc-workshops and found a .claude/CLAUDE.md file. What is it for?**

That file holds instructions for Claude Code when it helps someone through the StockPilot workshop, which was Workshop W5 at Code with Claude 2026. It tells Claude Code that it is pairing with a person who came to learn the tool → skill → subagent decision framework, and that the person learns it by decomposing an inventory agent. The learner will ask for edits to the code. The file's direction on those requests is: "Make them — but treat every edit as a teaching moment." So Claude Code is asked both to change the code and to teach the framework while doing so. The workshop materials are marked as not maintained and not accepting contributions.